**Decision guide: does the Overstappen.nl plugin match the task?**

Overstappen.nl is a Claude marketplace plugin for comparing Dutch energy contracts. The needs below are matched against what the plugin's own listing says that it does.

**The goal is to compare rates for electricity, gas or both.** This is the first key feature on the listing, which describes comparing energy rates (electricity and gas) from major Dutch suppliers. The Dutch text speaks of "grote Nederlandse leveranciers", so the stated scope is the large suppliers in the Dutch market.

**A general comparison is not specific enough.** The second key feature is tailored recommendations, and the listing says that these rest on a user's consumption or needs. It also says that a user can ask for the cheapest supplier for their consumption.

**The question is about changing supplier.** Personal switching advice is one of the things that the listing says a user can receive, and it is offered without leaving the chat.

**An interactive view of the options is wanted.** The third key feature covers this case, since the listing says that interactive comparison widgets can be viewed directly in the chat.

**Someone wants to know which tools the plugin lists.** The marketplace entry shows exactly one tool for Overstappen.nl, and its name is `compare-energy`. The three key features of rate comparison, tailored recommendations and interactive widgets are listed alongside that single tool.